"Be specific," a core technique in Anthropic's article "Best practices for prompt engineering for 2026," means structuring instructions with explicit guidelines and requirements. The article says a prompt is specific enough when it includes four things: clear constraints such as word count, format and timeline; relevant context such as the audience and the goal; the desired output structure, whether table, list or paragraph; and any requirements or restrictions, such as dietary needs, budget limits or technical constraints.